A failed final result is what Anthropic's async tool loop tutorial for the Claude Messages API builds when a background call raises an exception. The `tool_result` block keeps the original `tool_use_id`, sets `"status": "failed"`, and lists the package name, the error type and the error message in its content. In Python, `error` comes from `future.exception()` on the finished job, and `package` is the name of the tested package:

```python
{
    "type": "tool_result",
    "tool_use_id": tool_use_id,
    "content": f"{package}: {type(error).__name__}: {error}",
    "status": "failed",
}
```